**Q: I'm building a task tracker in Claude Sheets and want a status picker, a done box, due dates, and owners. Where are those?**

In Claude Sheets, the beta spreadsheet built into Claude, right-click a cell, select "Insert," and then choose "Dropdown," "Checkbox," or "Date." Double-clicking a date opens a date picker for changing it, unless a formula calculates that date. Multi-select dropdowns aren't available yet.

Owners can be added as people, but only on Team and Enterprise plans. Type @ in a cell and select a person from your organization. One cell can hold several people, so for a task with two owners, click the cell to add more.